**Where the date appears in the Opus lineup on Agent Platform**

A line runs between versions 4.5 and 4.6 in the Opus IDs that Google Cloud's Agent Platform uses. Below it sit three deprecated models, each with an `@` and a date: `claude-opus-4@20250514` for Claude Opus 4, `claude-opus-4-1@20250805` for Claude Opus 4.1 and `claude-opus-4-5@20251101` for Claude Opus 4.5. Above it, no date is attached. Claude Models on Google Cloud (Google managed) identifies Claude Opus 4.6, 4.7, 4.8, 5, 5.5 and 5.6 as `claude-opus-4-6`, `claude-opus-4-7`, `claude-opus-4-8`, `claude-opus-5`, `claude-opus-5-5` and `claude-opus-5-6`.